The Zacks Data plugin, which brings financial data from Zacks Investment Research into an AI chat, lists four tools on its Claude marketplace page. They are `get_balance_sheet`, `get_cash_flow`, `get_company_snapshot` and `get_income_statement`. Three of the names refer to financial statements (balance sheet, cash flow and income statement), and the remaining one refers to a company snapshot.